# cURL or SDK client: who handles each detail on Claude Platform on AWS

A request to Claude Platform on AWS can be written by hand in cURL or sent through the SDK client (in beta). The table shows where the work falls.

| Detail | cURL | SDK client |
| --- | --- | --- |
| SigV4 signing | You set `--aws-sigv4` | Handled by the client |
| `x-amz-security-token` | You decide whether to send it | Decided from the credential source |
| `anthropic-workspace-id` | You add the header | Handled by the client |
| Base URL under AWS PrivateLink | Unchanged | Unchanged |

**Signing.** The option takes `aws:amz:<region>:<service>`, and the service is `aws-external-anthropic`. For an endpoint URL in `us-west-2`, it reads:

```bash
--aws-sigv4 "aws:amz:us-west-2:aws-external-anthropic"
```

A different service name, or a region that disagrees with the URL, yields a generic signature-rejection error with no specific diagnostic.

**Session token.** Send `x-amz-security-token` only with temporary credentials, such as those from IAM roles, SSO or STS. Leave it off for long-term IAM user credentials.

**Workspace.** The `anthropic-workspace-id` header identifies the target workspace. Calls to the Messages API, Models API, Files API and Claude Managed Agents endpoints, like other inference and resource requests, need it. The Admin API does not require it.

**Private networking.** The hostname `aws-external-anthropic.{region}.api.aws` is also the service's private DNS name. When an interface VPC endpoint has private DNS enabled, the name resolves to that endpoint inside the VPC, so neither kind of caller edits its URL.